# Four mistaken beliefs about steering several Claude models in one conversation

These beliefs come up when a Claude API harness routes a conversation across models and replays `thinking` blocks, which must pass a prefix check showing that the earlier conversation is unchanged.

**"Each model can have its own constant system prompt."** That fails whenever a model that runs the prefix check reads blocks from another model that runs it, and the same holds for separate tool sets. It passes if the other model's blocks carry no conversation record, as observed with Claude Opus 5. Blocks that a model cannot read are never prefix-checked at all.

**"An appended `role: "system"` message always delivers per-model instructions."** It is the normal vehicle, and it should state that the instructions replace the last model's. Inside a tool loop, though, Claude Sonnet 5.5 can ignore such messages. A route that switches there should carry every model's instructions, each labeled, in the shared `system` prompt.

**"Every Claude model accepts those messages."** Only models listed on the Mid-conversation system messages page do. Claude Sonnet 5 is one that is not listed, and `tool_addition`, `tool_removal` and `clear_at` are unavailable on such a model as well. Omit the messages from that model's requests only, and move the instructions and tools still in force into its top-level `system` and `tools`. The stored history keeps them, and the full history goes out again to a model that accepts them. If `prefix_diff.py` flags such a pair and nothing else differs, there is no finding.

**"Careful request building lets any model use the earlier reasoning."** A model that cannot read the blocks runs without them. A product that depends on the reasoning keeps the conversation on the producing model and switches at conversation boundaries. One that needs the older model on some turns accepts the loss there.